**Can we stop our 3P Claude Desktop from fetching the model catalog from `downloads.claude.ai`, or host it ourselves?**

Both are possible. The model catalog is Anthropic's signed list of model names, descriptions, and thinking or effort options for the model picker, and Claude Desktop v2.110.0 (2026-09-15) gave third-party (3P) administrators two settings for it. Setting `modelCatalogEnabled` to `false` keeps the app's built-in labels and makes no catalog request:

```json
{ "modelCatalogEnabled": false }
```

Alternatively, `modelCatalogUrl` makes the app fetch the catalog and its signature file from a mirror inside your network instead of `downloads.claude.ai`. Your mirror needs both files, and the document is still verified against the key built into the app.